Priya is building a weather assistant that calls a Model Context Protocol (MCP) server on protocol version `2026-07-28`. Her app can display interactive HTML, and she needs to know where to tell the server so.

The mechanism is extension negotiation, in which each side advertises the optional protocol additions (extensions) it supports. In `2026-07-28` and later, the client does this within each request, in `params._meta["io.modelcontextprotocol/clientCapabilities"].extensions`:

```json
{
  "jsonrpc": "2.0",
  "id": 1,
  "method": "tools/call",
  "params": {
    "name": "get_weather",
    "arguments": {
      "location": "New York"
    },
    "_meta": {
      "io.modelcontextprotocol/protocolVersion": "2026-07-28",
      "io.modelcontextprotocol/clientCapabilities": {
        "extensions": {
          "io.modelcontextprotocol/ui": {
            "mimeTypes": ["text/html;profile=mcp-app"]
          }
        }
      },
      "io.modelcontextprotocol/clientInfo": {
        "name": "ExampleClient",
        "version": "1.0.0"
      }
    }
  }
}
```

The key `io.modelcontextprotocol/ui` identifies the UI extension, and its value is the extension's settings object. Priya includes this block in every request, not only the first. On `2025-11-25` and earlier, the declaration goes in the `initialize` request instead.